**Q: Minimum number of cache markers for fixed tools plus a fixed system prompt, Claude API?**

One. Put `cache_control` on the last system text block:

```json
"system": [
  {"type": "text", "text": "<role and rules>"},
  {"type": "text", "text": "<reference material>", "cache_control": {"type": "ephemeral"}}
]
```

The marker is a breakpoint, and the cached prefix covers the rendered prompt from its start up to that breakpoint. The Claude API renders `tools` before `system`, so the tool definitions already fall inside the prefix and are cached together with the system prompt. They share one prefix, which also means that a byte changed in either the tools or the system text invalidates this breakpoint.